Weeks after setting up a sandbox on his Windows laptop, a data analyst named Olu learns that permissions on a locked-down folder have since changed. The setup could not write a deny on that folder at the time. He wonders whether the sandbox still trusts its old reading.

It does not. In Anthropic Sandbox Runtime (srt) on Windows (alpha), this command looks again at each exclusion whose deny could not be written:

```
srt-win profile status
```

The report reflects what the access lists say when they are read, not what they said when the profile read grant ran. An exclusion that has been opened up since is reported as `unprotected` at the next session start. One that can be denied by now is denied by the next run of the grant. Such objects do not make the grant incomplete; it reads as incomplete only when a run was cut short.